An admin dashboard at a code-documentation service has three badges for clients who applied to Anthropic: waiting, approved and turned down. The third badge has never lit up, and one game studio has been shown as waiting for a long time.

The dashboard assumes a signal that may not arrive. When a customer applies to Anthropic for Enterprise Frontier Safeguards (EFS), the platform retrieves the customer's user profile on Claude Platform and checks whether `storage`, `cmek` and `human_review_exemption` have become `active`. A decline might not appear in that response, so polling can't be relied on to tell an undecided application from a refused one. The fix is to ask the studio where its application stands. Meanwhile, the studio continues to be served as a customer without EFS.